The `self-hosted-2026-12-01` beta is refused on environment and skill requests by release 0.17 of self-hosted Claude Managed Agents and by earlier releases. On releases with workload authorization grants (beta), the request that adds a `wag` vault credential sends it in this header:

```
anthropic-beta: managed-agents-2026-04-01,self-hosted-2026-12-01
```

Release 0.17 and its predecessors lack grants. When rolling back to one of them, have clients stop sending `self-hosted-2026-12-01`.